**Is there a flag that adds org-admin rights on top of a normal `ant` login, and which version has it?**

Yes, `--admin`, available in the Anthropic CLI (`ant`) 1.39.0 or later:

```sh
ant auth login --profile admin --admin --base-url https://api.anthropic.com
```

It adds the `org:admin` OAuth scope, which organization-administration endpoints need, to the scopes that the login already requests. Other commands therefore keep working on that profile, unless the profile already stores `org:admin` alone. The `--base-url` flag keeps the login off a proxy or gateway named in `ANTHROPIC_BASE_URL`.

Requesting the scope doesn't guarantee it: the server grants `org:admin` only if your role actually has it. This login also makes `admin` the active profile, so switch back afterwards with `ant profile activate <profile>`.